Claude Opus 4.5, Claude Sonnet 4.5, and Claude Haiku 4.5 support a single thinking mode, manual extended thinking (`thinking: {"type": "enabled", "budget_tokens": N}`), and they think only if the request sets `thinking`. Availability notes apply to two of them:

- Claude Opus 4.5 (`claude-opus-4-5-20251101`) is deprecated on Anthropic-operated platforms.
- Claude Sonnet 4.5 is retired, except on Amazon Bedrock (`bedrock-runtime`).

The ID for Claude Haiku 4.5 is `claude-haiku-4-5-20251001`. None of the three offers adaptive thinking.